Sometimes an agent should reach an OAuth-protected MCP server as itself instead of acting as an end user. Claude Managed Agents (beta) supports this case with a vault credential for which the developer stores no token at all. It falls in the MCP credential category, and its type is `wag`, the workload authorization grants credential.